Text written by an MCP server can steer an agent's use of tools that have nothing to do with that server. In Claude Managed Agents (beta), tool names, descriptions, and results from the server land in the model's context as untrusted input, and `bash` on the self-hosted worker host is among the tools they can affect. Two precautions follow: limit the declarations to tools the agent is meant to have, and choose only servers you run or trust when wrapping an MCP server as custom tools.